Public filings, government indicators and special events each lend their name to a tool in a Claude plugin for risk workflows. The exact identifiers are `RAPublicFilingsTool`, `RAGovernmentIndicatorsTool` and `RASpecialEventsTool`, given on the marketplace page without separate descriptions. The plugin offering them comes from Dun & Bradstreet and is titled D&B Risk Analytics.